The office manager at a small design studio copies the same client details between tools every morning. She wants that chore to run by itself, but she has never written code and the studio has no developer. CodeWords is built for people in her position. It is an AI workflow automation platform that lets non-technical users create automations through conversational AI chat, so she would describe the chore in a conversation instead of programming it. The product is made by Agemo, which Anthropic's customer case study lists as a small software company located in Europe. The same case study names the Claude Platform as the Anthropic product that Agemo uses to build CodeWords.